An invoice-processing pipeline in C# has a step that extracts line items using the Claude API. The developer traces the pipeline's steps and wants the API's side of each call to appear beneath the step that caused it, so he can follow one invoice from start to finish.

With OpenTelemetry, the way to connect Claude API spans to your own traces is to call the Anthropic C# SDK from inside one of your own spans. A span records one operation and can contain others. The result has three levels: your span contains the SDK span, which contains the API span.

```csharp
var source = new ActivitySource("MyService");

using (source.StartActivity("extract_line_items"))
{
    var message = await client.Messages.Create(parameters);
}
```

The tracer provider that collects spans should add `"MyService"` with `AddSource`, next to `com.anthropic.sdk.csharp*`.